A research program manager is building a checklist of the rules on publishing and sharing results that her NIH-funded trial has to meet. Section 10.1.11 of FDA-Clinical-Protocol-Template.md, in the clinical-trial-protocol skill of Anthropic's anthropics/healthcare repository, says the study must comply with:

- the NIH Public Access Policy
- the NIH Policy on the Dissemination of NIH-Funded Clinical Trial Information
- the Food and Drug Administration Amendments Act of 2007 (FDAAA)
- the Clinical Trials Registration and Results Information Submission rule
- the NIH Data Sharing Policy (if applicable)
- the NIH Genomic Data Sharing Policy (if applicable)
- the NIH Data Sharing Policy and Implementation Guidance
- any other relevant policies, such as a data sharing or publication policy specific to an NIH Institute or Center (IC)

Two items carry the "if applicable" condition, so she checks whether each fits her trial. The last item prompts her to look for IC-specific policies.